**Q: Honestly, I type fast and I've never seen the point of talking to an AI. What do people actually use Claude's voice mode for?**

It fits moments when your hands are occupied or a keyboard would slow your thinking. Five uses stand out for voice mode, in which you speak to Claude and it replies aloud:

- **Planning your day:** Claude briefs you on what's ahead while you get ready.
- **Learning:** you explore a new subject during a commute, a workout, or chores.
- **Creative thinking:** you develop an idea by reasoning out loud with Claude.
- **Preparation:** you rehearse an interview or an important conversation through natural dialogue.
- **Capturing ideas:** you talk a thought through as soon as it arrives, wherever you happen to be.